Not every Claude beta feature is necessarily reachable on Amazon Bedrock, which offers just the ones it supports. To request one of those, a `bedrock-runtime` caller sets the `anthropic_beta` field in the InvokeModel request body, and a `bedrock-mantle` caller sends the `anthropic-beta` header. For pass-through of beta features, with some feature limitations, a developer sends `anthropic-beta` headers to Claude Platform on AWS.